**Q: I assume the claude-for-msft-365-install manifest build fails on any mistake in `access_policies`. So if it isn't rejected, my statements are all fine?**

That assumption is wrong. The manifest build script in the claude-for-msft-365-install plugin rejects an `access_policies` value when it isn't valid JSON. A statement that is well-formed JSON but doesn't fit the statement grammar gets a warning, not a rejection. This value parses, so it is not rejected, but its `effect` is neither `"allow"` nor `"deny"`, so the script warns on it:

```json
[{ "effect": "block", "action": "thumbs" }]
```

Getting past the JSON check therefore tells you that the array of allow/deny statements for the Claude Office add-in parsed. You still have to read the warnings to learn whether each statement fits the grammar.